**Decision guide: does the webinar "Building Products on Claude Opus 4.7" fit your stage?**

Anthropic's webinar "Building Products on Claude Opus 4.7" features two customer companies, Solve Intelligence and Blitzy, both of which operate Claude in production. Anthropic intends the session for two kinds of viewer, and the questions below help you place yourself and pick what to watch for.

**Are you evaluating Claude for your product?** You are in the first intended group. The webinar contains two live product demos, in which Solve Intelligence and Blitzy demonstrate how they integrated Claude into their products. Anthropic says the demos use real workflows and show real results.

**Are you already building on Claude?** You are in the second intended group. One of the listed topics is prompting in production, and it draws on two kinds of input. Anthropic gives its practical prompting guidance, and both customer teams explain how they think about prompting strategy at scale.

**Do you want to hear from practitioners?** The insights on offer are practitioner-level, and they come from the two teams that carried out the integrations. According to Anthropic, viewers can expect practical takeaways that they can apply immediately.

The two audiences are not assigned separate parts of the session. The demos and the prompting discussion belong to the same webinar, which addresses evaluators and current builders alike.